To give a Claude Enterprise member a $750 USD spend limit, convert the dollars to cents and send the result as a string: `amount="75000"`. Sending `"750"` would mean $7.50. The reason is that money is represented as decimal strings in minor units, for example cents, throughout both the Spend Limits API and the Usage and Cost Analytics API. The rule covers values you read as well as values you write, including `period_to_date_spend` on spend limit rows and `cost.amount` on cost rows.